**Outcomes in Claude Managed Agents: which tasks it suits**

Outcomes, part of the Claude Managed Agents beta, gives a session a second agent, the grader, whose only job is to check the working agent's output against a rubric you write. It fits a task when you can put in writing what good looks like. The clearest matches are tasks that reward attention to detail or demand exhaustive coverage. A cited research brief is one example: the rubric can list seven topics the brief must cover and require every quoted string to appear on the page it is attributed to.